**Defining an MCP tool that takes no arguments**

A tool that only reports the server's time has no parameters to describe, yet in the Model Context Protocol (MCP) its `inputSchema` cannot be `null`. One valid solution is an object schema that forbids additional properties, so the empty object `{}` is the sole accepted input:

```json
{
  "name": "get_current_time",
  "description": "Returns the current server time",
  "inputSchema": {
    "type": "object",
    "additionalProperties": false
  }
}
```

This definition is the parameterless example given in SEP-1613, the proposal created on 2025-10-06. Changes after its finalization appear in the current specification and changelog.